# Test plan: simulated failures for a Claude API client

These tests feed fake responses to our Claude API wrapper and verify how it classifies them.

**Suite 1: listed pairs.** One test runs for each entry of this Python dictionary, which maps an HTTP status to its error type.

```python
LISTED_PAIRS = {
    400: "invalid_request_error",
    401: "authentication_error",
    402: "billing_error",
    403: "permission_error",
    404: "not_found_error",
    409: "conflict_error",
    413: "request_too_large",
    429: "rate_limit_error",
    500: "api_error",
    504: "timeout_error",
    529: "overloaded_error",
}
```

**Suite 2: pairs outside the dictionary.** The mapping has exceptions, and the wrapper must survive them.

- Send `invalid_request_error` with a 4XX status that isn't a key above. The API might use that type for unlisted 4XX codes.
- Send `timeout_error` with a 500, which the API returns when a request reaches the server's time limit before the response starts. The wrapper should label it a timeout, as it does for a 504 (timed out while processing), and recommend the streaming Messages API for long-running Messages API requests.

**Suite 3: a 429 about schemas.** Return a 429 whose error code is `schema_compilation_rate_limit_exceeded`. This code concerns structured outputs: the organization has consumed its share of the time for compiling JSON output schemas. The expected advice is to retry later or to send fewer different schemas.

**Suite 4: failure inside a stream.** Open a streaming response over server-sent events (SSE) with status 200, emit some content, then emit an error. The wrapper passes only if it reports a failure. Status-code handling can't see this error, because the 200 was already returned. The test must not count on the SDK to recover either, since the SDK doesn't retry an error in a stream.